`$(go env GOPATH)/bin` has to be on your `PATH` after a source install of Anthropic's `ant` CLI for Claude Platform, because that is the directory receiving the binary. If it is absent, this fixes it:

```bash
export PATH="$PATH:$(go env GOPATH)/bin"
```

The install step that puts the binary there works with Go 1.26.11 and later versions, and it uses `go install`:

```bash
go install github.com/anthropics/anthropic-cli/v2/cmd/ant@latest
```